**`skills-ref validate` and `claude plugin validate`: content checks for skills**

`skills-ref validate` and `claude plugin validate` are two commands for validating a custom Claude skill before upload. A custom skill is a folder with a `SKILL.md` file of instructions, and these commands examine what the skill contains rather than the shape of the ZIP archive it is packaged in. A third option needs no command: ask Claude to review the folder against the Agent Skills specification at agentskills.io/specification, the standard that skills follow.